**Keeping only the third run**

Running a whole migration from start to finish, throwing the result away, improving the rules and workflow, and starting over is how Mike Krieger ported a Python codebase to TypeScript with Claude Code. Only his third run was kept. Jarred Sumner took a staged route for Bun's Zig-to-Rust port, placing reviews and gates at each stage. The two efforts shared a similar structure and similar loop workflows, but Sumner's staged method is the one mostly reflected in the six-step process that Anthropic published on July 16, 2026, in its article on large-scale code migrations with Claude Code.